**Cheat sheet, please: thinking `display` values versus what streams.**

On the Claude API, `display` decides what the `thinking_delta` events of a streamed thinking block contain:

- `"titles"` puts one thinking title in each event that has text.
- `"updates"` gives text in progress update blocks and an empty string in reasoning blocks.
- `"omitted"` still sends at least one event, carrying an empty string.
- `"summarized"` carries the summary text.

The last value has a timing caveat. On some models the summary doesn't flow while Claude thinks; Claude Opus 5.6 and Claude Sonnet 5.6 deliver it after the reasoning in each block ends, so expect a stretch without text first.